**Q: My plan: each time our .NET service uses a file stored in the Claude Files API, it pushes the expiry out another day. Which call does the refresh?**

That design won't work, since a file's expiry is settled when you upload it. In the C# SDK you set `ExpiresInSeconds` on `FileUploadParams`, the clock runs from the moment of upload, and the value can't be changed later. Using the file in a message leaves the deadline where it was.

Missing the deadline has a hard consequence: a message that references an expired file fails. Choose a value at upload that covers the whole period in which you'll send messages about the file. It must be a whole number of seconds from 3,600 (1 hour) to 7,776,000 (90 days). All of this goes through `client.Files` with no beta header, on SDK 12.41.0 or later.